After running a tool, a freelance Rails developer has to put Claude's previous reply back into the conversation history, and he has been copying over only its text. The Ruby client in the Model Context Protocol (MCP) tutorial "Build an MCP client" (docs version 2026-07-28), built on the Anthropic Ruby SDK, solves this with a private helper, `assistant_content(response)`. It turns each of four block types under `Anthropic::Models` back into request parameters: text, tool calls, thinking and redacted thinking. Thinking blocks keep their signature, since the API rejects a follow-up request when they are altered.

```ruby
def assistant_content(response)
  response.content.filter_map do |block|
    case block
    when Anthropic::Models::TextBlock
      { type: "text", text: block.text }
    when Anthropic::Models::ToolUseBlock
      { type: "tool_use", id: block.id, name: block.name, input: block.input }
    when Anthropic::Models::ThinkingBlock
      { type: "thinking", thinking: block.thinking, signature: block.signature }
    when Anthropic::Models::RedactedThinkingBlock
      { type: "redacted_thinking", data: block.data }
    end
  end
end
```

The client then appends `{ role: "assistant", content: assistant_content(response) }` to `messages`.